The code-modernization plugin for Claude Code, kept in the GitHub repository anthropics/claude-plugins-official, can draw a live progress pane next to the transcript while its commands are running. The pane works for a system written in any language. It displays four main things: a map of the code, the steps already done, every module along with how far it has come, and the command to run next. The pane is an early access feature.